**Two proposals for one pipeline**

While designing an agent that reacts to repository pushes, Mei finds two Model Context Protocol (MCP) proposals that both concern server-pushed occurrences. She assumes they compete and that her team must pick one.

They are complementary. The MCP Events Extension (SEP-3415, created 2026-10-05, status Final) covers how a client discovers event types, subscribes, and receives occurrences by poll, push or webhook. It leaves one application-layer step to the client: getting the received event to the model.

SEP-2495, titled Event-Driven Tool Invocation, addresses that step, namely how a server-pushed event re-enters the LLM. Mei uses SEP-3415 to work out how her client receives the push event, and she reads SEP-2495 as related work on how that event then reaches the model.